**Telling whether Claude's self-checking is working**

A team that wants to know whether letting Claude check its own work pays off can look early at how often agent-written changes pass CI on the first attempt. Later results show up in two other numbers: the time each PR spends in review, drawn from PR metadata, and the change failure rate recorded in an incident tracker. Review time is expected to drop when tests begin catching the problems reviewers once had to find. These leading and lagging indicators belong to the feedback-loop play in Anthropic's AI-native SDLC playbook of August 21, 2026.